Imagine two keys calling the Claude Enterprise Plugins API after the Compliance API has been switched off. The first has no organization of its own, and every request it sends comes back `404`. The second was created in an organization and lacks both `read:plugins` and `read:org_audit`; its `GET` requests come back `400`. The cause in the second case is that its only read access comes from a scope that grants plugin reads solely while the Compliance API is on, namely `read:compliance_org_data`.